For a support-ticket deduplication tool, an engineer converts older decimal vectors to one bit per value with a home-made script. It sets a 1 for anything zero or above and fills bytes from the right. The output should follow the same rules as newly fetched compact vectors.

Those come from Voyage AI, a third-party provider of embeddings (numerical vectors of meaning; Anthropic has no such model), through `output_dtype` set to `binary` or `ubinary` on supported models. Its binary quantization differs from the script twice. Only positive values become 1, while zero and negatives become 0. In each packed group of eight, the leftmost bit is the most significant.

Take the bits 0, 1, 0, 0, 1, 1, 0, 1, packed as 01001101. With `ubinary`, they convert directly to the unsigned integer 77. With `binary`, the offset binary method gives the signed integer 77 - 128 = -51.